An office manager at an engineering firm asks for an internal people finder that shows a person's own Zoom contacts, displays details for one of them, and searches everyone in the company. The developer assumes every permission begins with `team_chat`, which is true for only two of the three. The granular OAuth scope reference in the Zoom plugin, from Anthropic's knowledge-work-plugins repository, lists these Zoom Team Chat contact endpoints:

- Get user's contact details: `team_chat:read:contact`
- List user's contacts: `team_chat:read:list_contacts`
- Search company contacts: `contact:read:list_contacts` or `contact:read:list_contacts:admin`

Company search uses the `contact` prefix instead. Its name differs from the scope for listing a user's contacts only by that prefix, so the two are easy to confuse. Of the three endpoints, only company search lists an `:admin` variant.